The Cloudflare plugin is listed in the Claude plugin marketplace on claude.com. Its stated purpose is to help users build, test and deploy applications on Cloudflare. Two components do this work: platform guidance Skills, which give guidance on the Cloudflare platform, and the Cloudflare MCP server. The listing's address is https://claude.com/marketplace/plugins/cloudflare.